An MCP Server in the Model Context Protocol (MCP) is not equivalent to calling a service's API directly. It comes with tool schemas and functions already defined, ready for Claude to use. With direct API calls, the developer still has to write both the schemas that describe each tool and the function implementations behind them. The benefit of the MCP Server is saved development time.